Letting sandboxed commands on Windows reach servers on `localhost` takes two steps in Anthropic Sandbox Runtime (srt), because on Windows (alpha) loopback access belongs to the install. The first step is installing with `npx @anthropic-ai/sandbox-runtime windows-install --allow-loopback`. The second is setting this in the configuration:

```json
{ "network": { "allowLocalBinding": true } }
```

That key, `network.allowLocalBinding`, starts out off, and macOS uses it too, to open local ports.